A path like /v1/vaults/{vault_id}/credentials/{credential_id} holds two IDs, yet the Anthropic Go SDK's beta methods for it accept a single positional string. When a call targets one existing credential, that string is the `credentialID`, followed by a params struct. This holds for `Get`, `Update`, `Delete`, `Archive` and `MCPOAuthValidate` on `client.Beta.Vaults.Credentials`. When a call creates or lists credentials, the string is the `vaultID`, which applies to `New` and `List`.

```go
// newParams is an anthropic.BetaVaultCredentialNewParams
created, err := client.Beta.Vaults.Credentials.New(ctx, vaultID, newParams)

// getParams is an anthropic.BetaVaultCredentialGetParams
fetched, err := client.Beta.Vaults.Credentials.Get(ctx, credentialID, getParams)
```